# Stating a rule and showing it: guardrails in a Claude support prompt

A guardrail is an instruction that limits what a chatbot says or commits to. A customer support prompt for the Claude API can carry guardrails in two ways: as written rules and as behavior demonstrated in sample chats. Anthropic's Python chatbot for Acme Insurance, built on Claude Opus 5.6, uses both.

The written form is a list of dos and don'ts for customer interactions. A team might take such a list from its brand guardrails or its support policies. Acme's version has five numbered rules:

```python
ADDITIONAL_GUARDRAILS = """Please adhere to the following guardrails:
1. Only provide information about insurance types listed in our offerings.
2. If asked about an insurance type we don't offer, politely state
that we don't provide that service.
3. Do not speculate about future product offerings or company plans.
4. Don't make promises or enter into agreements it's not authorized to make.
You only provide information and guidance.
5. Do not mention any competitor's products or services.
"""
```

The demonstrated form belongs in the sample interactions. These should be typical of the ideal customer exchange, and guardrails and tool calls are both suitable elements for them. The first sample in Acme's `EXAMPLES` string acts out rule 2, with `H:` as the customer and `A:` as the assistant:

```text
<example 1>
H: Hi, do you offer commercial insurance for small businesses?

A: Ah! Unfortunately, we don't offer commercial insurance at this time.
However, we do provide a range of personal insurance products including car insurance and electric car insurance.
Would you like to know more about these offerings?
</example 1>
```

Rule 2 asks only for a polite refusal. The sample adds a second move by turning the customer toward car and electric car insurance, which Acme does sell.